**Connect early to see a subagent's first response**

Timing decides how much of a Claude Managed Agents subagent you see live. Open its thread stream while a model request is already underway and that request yields no preview text on your connection. Drop the connection and return, and the gap stays unfilled. Both effects follow from the no-replay rule for event deltas in the `managed-agents-2026-04-01` beta. The remedy is to start the child's watcher the moment the session-level stream emits `session.thread_created`, so that previews begin with the child's first response.